The ticket screen at a streaming music service expects a short description first and a category second, with nothing else. The developer's Claude API prompt mentions both items once, in no particular order, and never says where the reply should stop.

Anthropic's example ticket routing prompt is explicit about sequence. It tells Claude to write a one-sentence summary of the request in `<summary>` tags first, and then to output the classification label, called the intent, in `<intent>` tags. After the examples, it restates the order and limits the output in its closing lines:

```text
Remember to always include your one-sentence summary before your intent output. The summary should be enclosed in <summary> tags and the intent in <intent> tags. Return only the summary and the intent.
```

The music service's developer can state the order early in the prompt and end with this same reminder.